**We reach Claude through Amazon Bedrock and Claude Platform on AWS. Is OpenTelemetry API tracing available on both?**

Only on one of them. API tracing, where the Claude API produces the spans, is supported on three platforms, whether used alone or combined with SDK tracing:

- Claude API
- Claude Platform on AWS
- Claude Models on Google Cloud (Anthropic managed)

The overall OpenTelemetry feature has a wider list. It is also stable on Amazon Bedrock, Amazon Bedrock (bedrock-runtime), Claude Models on Google Cloud (Google managed), and Microsoft Foundry. Those four are not among the platforms listed for API tracing, though. Plan on API tracing for your Claude Platform on AWS traffic, and don't count on it for Amazon Bedrock.